A research assistant app sends its first request to Claude Mythos 5.2 on the Claude API and gets a 404 `not_found_error`. The company has a legacy zero data retention (Legacy ZDR) arrangement, and the developer is about to change the workspace's storage setting to see whether that helps.

The 404 has two possible causes. Claude Mythos 5.2, 5.1 and 5 are Covered Models, which require 30-day data retention unless the organization qualifies to use them with zero data retention. For the Claude Mythos models, an unmet requirement returns a 404 `not_found_error`, where other Covered Models return a 400 `invalid_request_error`. A 404 can also mean the organization doesn't have access to the model.

The developer should ask the Anthropic account team to confirm access before turning on retention. Enabling 30-day retention would cover the workspace's requests to every model.